A skill or agent in an enabled Claude Code plugin does not put its whole text into context up front: the full text loads only when that skill or agent is used. Its name and description are still present on every turn if Claude can invoke it on its own. MCP servers, the tool servers a plugin can define, are handled differently, and what they add per turn follows MCP tool search.